**Q: Full tool list for the Railway connector in the Claude marketplace?**

The Railway connector, which lets Claude work with your Railway workspaces, provides 16 tools. In alphabetical order they are:

- `accept-deploy`
- `create-deployment`
- `create-project`
- `delete-feature-flag`
- `deploy-artifact`
- `get-feature-flag`
- `get-logs`
- `get-status`
- `list-deployments`
- `list-feature-flags`
- `list-projects`
- `list-services`
- `railway-agent`
- `redeploy`
- `set-feature-flag`
- `whoami`

Four of the 16 tools deal with feature flags. The `railway-agent` tool is a conversational bridge to Railway's own infrastructure agent, included for complex, multi-step operations.